An operations coordinator at a logistics firm tracks shipments in a tangle of spreadsheets. He has never studied programming and assumes a custom tool is out of his reach.

Michael Truell, co-founder of the AI coding platform Cursor, explained in a Q&A with Anthropic why that barrier existed and what has shifted. Building software was hard, he said, because computers couldn't fill in the gaps, so everything had to be spelled out exactly for them. Over the past few years, in his view, it has started to feel like working with a human colleague. With Cursor, he said, "it looks like asking a bunch of helpers to go and build parts of your software." Truell added that people with no engineering background at all can build their own internal tools, purpose-built for their workflow.